**Q: I'm reading up on Anthropic's long-horizon coding agent demo from AWS re:Invent 2025. What was the agent getting wrong about deployment in its earlier runs?**

The CLAUDE.md file in the now-archived `riv2025-long-horizon-coding-agent-demo` repository describes a sequencing failure in the runs for GitHub issues #17 and #22. The agent, which builds full-stack apps from GitHub issues, wrote its AWS CDK infrastructure code and its backend Lambda handlers simultaneously. It never paused for the CI/CD pipeline to deploy the stack. It also never wired `VITE_API_URL`, the environment variable that gives the frontend its API address, into the frontend. These observations led to a prompt update in commit `3744400` that made the agent deploy the CDK stack first.